**The Claude Code permission prompt**

A permission prompt in Claude Code shows the action Claude is about to take and then lists your options. A Bash prompt for `npm test` in Manual mode offers four:

- Yes
- Yes, and don't ask again for: npm test *
- Yes, and switch to auto mode
- No

The list varies. "Yes, and switch to auto mode" is absent from some prompts, and prompts for commands such as `watch` or `find -delete` offer only a one-time approval.